Omar is porting a shell script to Rust. The script glued together a JSON string holding the model name and the user's question, and he would like to stop assembling request bodies by hand.

The Anthropic SDK for Rust (the `anthropic` crate, in public beta) builds a message request with `MessageCreateParams::new`:

```rust
use anthropic::types::messages::{MessageCreateParams, MessageParam, Model};

let params = MessageCreateParams::new(
    Model::ClaudeOpus5_6,
    [MessageParam::user("Hello, Claude")],
    1024,
);
```

The first argument is a `Model` value, here `Model::ClaudeOpus5_6`. The second holds the messages, and `MessageParam::user(...)` creates one that comes from the user. The example passes `1024` as the third argument. Omar swaps the greeting for his own question. Building `params` sends nothing; the request goes out when he passes it to `client.messages().create(params).await?` on a `Client`.